Listing a server's tools, calling one of them and reading a resource can all happen over a single Model Context Protocol (MCP) connection. With the experimental `mcpdo` client, find a catalog entry, connect to it, and address it by name:

```bash
mcpdo servers/list                            # catalog entries you can connect
mcpdo connect my-server                       # connect a catalog entry
mcpdo @my-server tools/list
mcpdo @my-server tools/call echo message:=hi
mcpdo @my-server resources/read file:///tmp/notes.txt
```

Afterwards, `mcpdo connections/list` reports what remains open, and the session ends with `mcpdo disconnect my-server`.